**Q: I cloned anthropics/oncall-kit and there's a TAG-SETUP.md in it. What's it for, and when do I deal with it?**

TAG-SETUP.md is the On-Call Kit's guide to getting Claude Tag ready, Claude Tag being @Claude living in your Slack channels. It sorts the preparation into three parts: what you can do yourself as a team member, what only the Owner of your Claude organization can do, and what to send that Owner, including a message you can paste with the blanks filled in. Finish it before Phase 4 of the kit's guided setup. You don't have to remember the timing on your own, because Phase 0 of the setup reminds you.